**Config files in our repo pin each custom Skill to a timestamp-looking version from the `skills-2025-10-02` days. How should a pinned entry look now?**

Replace each epoch-microsecond value with the Skill version's `id`, or with `latest` if you want the newest version. A Skill reference in a Claude Messages request accepts a version ID, `latest`, or, for Anthropic Skills only, the catalog version. A pinned custom Skill in Python looks like this:

```python
container = {
    "skills": [
        {
            "type": "custom",
            "skill_id": "skill_01AbCdEfGhIjKlMnOpQrStUv",
            "version": "skver_01AbCdEfGhIjKlMnOpQrStUv",
        }
    ]
}
```

The ID comes from the create-version response or the List Skill Versions API. For production, prefer the ID: with `latest`, a version uploaded by anyone in the workspace immediately changes what your agents run.